A software engineer hears that a salesperson at Anthropic built an email assistant and asks the obvious questions: how big is it, who wrote it, and how does it avoid quoting outdated product details?

The tool is CLAFTS (Claude Drafts), Jared Sires's Gmail application for drafting customer replies, described in Anthropic's June 5, 2026 article. It runs on roughly 4,300 lines of code, almost all written by Claude Code. For context it pulls from a shared Google Drive folder and other third-party tools, and it matches Sires's writing style. It stays current by referencing Anthropic's public documentation through web search: when Anthropic ships a product change, the documentation reflects it and Claude picks it up on the next draft. "I don't need to keep all of that in my head," Sires said.